The communications officer at an animal shelter pastes his notes into Claude, asks for a donor letter, and gets something competent that could have come from any charity. He rewrites it by hand and wonders whether he is doing something wrong.

Anthropic's page for the webinar "Claude for Nonprofits: A Staff Guide to Making Claude Useful on Day One" describes this pattern as the usual one. It says most nonprofit staff on Claude open a chat, paste something in, get "a decent but generic answer," and go back to doing the work by hand. Its verdict is "It isn't you." The reason it gives is that the work that matters lives in staff members' files, their donor records and their colleagues' heads, and Claude can't see any of it yet. The session addresses that gap by showing how Claude learns where things live and how the organization writes.